**Q: Programmatic tool calling is a stable feature, so any Claude model should handle it wherever I deploy. Correct?**

Stable doesn't mean universal. Programmatic tool calling, in which Claude calls your tools from code in a code execution container, works on select models only, and the set depends on the platform. Four platforms offer it through the Messages API: the Claude API, Claude Platform on AWS, Claude Models on Google Cloud (Anthropic managed), and Microsoft Foundry (hosted on Anthropic). Check the model and the platform together. Claude Opus 5.5, for example, is listed on all four. Claude Mythos 5.2 is listed on three and missing from Claude Platform on AWS. Claude Haiku 4.5 accepts `code_execution_20260120` and later tool versions but doesn't support programmatic tool calling.